**Q: I just cloned cwc-workshops and opened the StockPilot folder. There's a `before`, a `starter` and a `cma.py` under `agents/`. Which one am I supposed to touch?**

Edit `agents/starter/agent.py`. In the StockPilot workshop repository (`agent-decomposition/`), `agents/starter/` is your working copy, and its `agent.py` is the Claude Managed Agents (CMA) config that you change. `agents/before/` holds the original agent, which uses the raw Messages API and a 402-line prompt, and it is read-only. `agents/cma.py` contains the shared CMA helpers, deploy and run_session. After an edit, this command pushes your config:

```bash
uv run deploy starter
```